**Tool-result clearing: a sub-transcript operation**

Tool-result clearing, part of context editing on the Claude API (beta), changes only a portion of the transcript. It walks the message list and replaces old `tool_result` content blocks, which hold the output of tool calls, with a short placeholder. User messages, assistant reasoning and the `tool_use` record of each call are left as they were. Since the `tool_use` record stays, the model still knows that it made the call even though the bulky payload is gone.